**What ties an agent to what it needs to run on its own**

Running an agent autonomously takes more than the agent itself. The agent also needs an environment, credentials and initial events, and it may be given a schedule. In the Claude Managed Agents beta on the Claude API, the configured instance that binds an agent to these pieces is called a deployment, and its object type is `BetaManagedAgentsDeployment`.